Retired engineer Walter talks to Claude on his phone very slowly, leaving gaps after each phrase. He packs four questions about his garden into one breath and waits politely through answers that miss his point.

All three habits can go. In voice mode, Claude's beta feature for spoken conversations on all plans, Claude is designed to follow natural speech patterns, so slowing down or inserting artificial pauses is unnecessary. For a question with several parts, asking them one at a time can help: Walter might ask about soil first and watering afterward. When a reply heads in the wrong direction, he doesn't have to sit through it. He simply begins speaking, and Claude stops and listens.